Gamma appears in the Claude marketplace on claude.com as a plugin. Its listing describes it with the line "Create presentations, docs, socials, and sites with AI." In fuller terms, the plugin turns ideas into four kinds of output: presentations, documents, social media posts and websites. The listing says this work happens directly from Claude, and it offers an "Add to Claude" link for adding the plugin.